An online store's release bot gets restarted while the `checkout` package's tests are still going. The developer's first draft records "tests failed" in the history, although nobody knows how those tests would have ended.

Anthropic's Python tutorial for async tools on the Claude Messages API, which let slow calls run in the background, handles a stopped call differently. Its cleanup code ends the call with `"status": "failed"`, while the content reports the outcome as unknown and starts with the package's name:

```python
{
    "type": "tool_result",
    "tool_use_id": tool_use_id,
    "content": "checkout: This tool call was stopped before it finished. Its outcome is unknown.",
    "status": "failed",
}
```

One such `tool_result` is written for every call that is still running when the loop stops. It goes into `messages` without any request being sent, so it matters once the release bot saves the conversation and sends it again later.